# Questions and Answers on Task 5 of the Initiating-Coverage Skill

**Where does Task 5 come from, and what does it do?**
It belongs to the `initiating-coverage` skill in the equity-research vertical plugin of Anthropic's `financial-services` GitHub repository. Named Report Assembly, it is the skill's final assembly task, in which the comprehensive equity research report is written and delivered as a DOCX file.

**Who is the report meant for?**
According to the skill, the readers are institutional investors making million-dollar decisions. On that basis it sets a target of institutional quality indistinguishable from JPMorgan or Goldman Sachs research.

**How does the skill describe the work behind it?**
It calls the report the final work product of a 6-10 hour equity research process, one that has to be complete, comprehensive, professional, thorough and dense.

**What valuation work must exist before writing starts?**
The Task 3 valuation has to be finished. The checklist confirms a price target, a recommendation of BUY, HOLD or SELL, a DCF (discounted cash flow) analysis with a sensitivity table, and a comparable companies analysis with a statistical summary.

**How much space do forecasts and scenarios get?**
Projection Assumptions takes 2,000-3,000 words and goes through the detail for each product and each region. Scenario Analysis takes 1,500-2,000 words and states specific parameters for the Bull, Base and Bear cases.

**Does the rating count as investment advice?**
No. The repository's README states that nothing in it constitutes investment, legal, tax or accounting advice, that its agents do not make investment recommendations, and that they draft work product for review by a qualified professional.